**Our reviewers want Anthropic's security certificates and accessibility reports. Where would I even look for those?**

They come from two places. Anthropic's security documentation is available on its Trust Portal, and it includes SOC 2 Type II reports along with ISO 27001 and ISO 42001 certificates. Accessibility documentation is handled differently: Accessibility Conformance Reports, also called VPATs, cover the Claude web and mobile apps and are available on request. In practice, start with the Trust Portal for the SOC 2 Type II reports and the two ISO certificates, and ask Anthropic directly for the VPATs for the web and mobile apps.